In the Realize Plugin on the Claude marketplace, realize-analyst handles questions that a user asks in natural language about Realize campaigns, accounts, conversion tracking or performance data. It routes each request to the right Realize MCP tool, or to several tools where needed. The Realize MCP is the plugin's connection to mcp.realize.com.